A teammate archives an agent in the Claude Console, and the next plan from the `ant` CLI ends with `This plan cannot be applied:` before the command exits with `refusing to apply`. `ant apply` reacts this way to any Claude API resource edited, archived or deleted outside its files. When the files should win, and you have confirmed that no other outside changes would be lost, rerun with the `--force` flag:

```bash
ant apply --force .
```